**Placing a `failed` result in `messages` (async tools, Claude API)**

A `failed` result, which ends an async tool call early, is added to `messages`. When no response from Claude follows the call's last result, it replaces that result and is not added as a second one. If the replaced result was a progress update (a late result with `status` `running`), copy its output into the new block or the output is lost. Should the last response have a `tool_use` block with no result, such as a held call to the `wait` tool, answer it in the same message. Answer a wait call with `A result arrived.`